A finance analyst opens the AWS billing data and sees all of the company's Claude usage on Amazon Bedrock charged to a single identity, even though forty developers use Claude Code. He has been guessing at a split by headcount in a spreadsheet.

The single identity is expected when traffic goes through Claude apps gateway. By default the gateway signs each Bedrock request with its own principal, which is the task role on ECS or the IRSA role on EKS, so AWS attributes everything to that one IAM principal. The gateway's administrator can break the total apart inside AWS's own billing data in two ways:

- **Per developer**, by setting `assume_role` on the Bedrock upstream, which needs a gateway running Claude Code v2.1.281 or later.
- **Per team**, by using Bedrock application inference profiles tagged with the team.

The analyst doesn't have to pick one, because the two methods combine.